**Q: Why does `caller_permission_mode` in my Compliance API remote session transcript not match the mode the session was running in? Bug?**

That mismatch is expected. In the "Retrieve remote session messages" endpoint, `caller_permission_mode` belongs to a Control block (`type: "control"`) with `subtype` `remote_tool_call`, an event in which the server sent the user's computer a request about a tool call. The field holds the permission mode that the server sent with that request, for example `default`, `plan` or `acceptEdits`, and this can differ from the session's own mode. A session that bypasses permissions shows `auto` or a stricter mode here. The field is null when the server sent the request as the session wrote it, and more values may be added.